At two in the morning, an on-call engineer for a ticketing site was paged because checkout requests were failing in production. The evidence was scattered: logs in one place, metrics in another, traces in a third.

AWS Agents for DevSecOps, a plugin for Claude Code, investigates production incidents by querying logs, metrics and traces across the user's connected observability tools, meaning the monitoring systems that collect this data. The investigation covers the tools that are connected, and operational incident response is the job of AWS Ops Agent, one of the plugin's two agents.

With the plugin installed and AWS credentials configured, the engineer describes the symptom in plain words. The plugin's listing gives a prompt that fits this case: "Investigate why my service is returning 500 errors". The whole exchange takes place in the editor.